**Won't Claude scan backward and reuse whatever part of my prompt didn't change?**

*I heard prompt caching has a "lookback", so I stopped worrying about where my breakpoint goes.*

The lookback does less than you heard. It does not discover stable content sitting behind a breakpoint (a block marked with `cache_control`). All it can find are cache entries that earlier requests wrote, and requests write only at their own breakpoints.

Suppose every Claude API call of yours carries a long product catalog followed by a changing message, and the only breakpoint is on the message. No request ever wrote an entry that ends at the catalog, so the lookback has nothing to match, however constant the catalog is. Mark the catalog's last block instead. An entry then exists at that point, and later requests can read it.